# Decision guide: interrupts and error results in the TypeScript and Python Agent SDKs

Both Agent SDK languages support streaming input, which holds a session open for several messages. Claude closes each response with a result message. Use these questions to pick the right calls.

**You want to stop a response and keep the session. What do you call?**
Call `interrupt()` on the object running the session.

- In TypeScript, that is the `Query` object. Give `query()` an async generator as `prompt`, store the return value with `const conversation = query({ prompt: messages() })`, loop over it with `for await`, and call `await conversation.interrupt()`.
- In Python, that is the `ClaudeSDKClient`. Call `await client.interrupt()`. A `receive_response()` loop that is reading the response ends at the interrupted response's `ResultMessage`. Hold the next `client.query()` until that result has arrived.

**A response ends in an error result. Do you need exception handling?**

| Situation | What happens |
|---|---|
| TypeScript, last response | The loop over `query()` yields the result, then throws |
| TypeScript, earlier response, generator still has messages to send | The error result doesn't throw |
| Python, `receive_response()` on a `ClaudeSDKClient` | The error result is yielded and nothing is raised |

TypeScript code should surround the loop with `try`/`catch` to cover the first row. Python code learns about the error by reading `subtype` on the `ResultMessage`, because `receive_response()` raises no exception for it.

**The TypeScript loop has thrown. How does the conversation go on?**
Begin a new `query()` call that resumes the session, and send the user's next message through it.